**Q: When my client asks an MCP server for completions, how do I tell it what the argument belongs to?**

Use the `ref` parameter of the `completion/complete` request. In the Model Context Protocol (MCP) schema version 2026-07-28, `ref` is required and takes one of two types: a `PromptReference`, which identifies a prompt, or a `ResourceTemplateReference`. A prompt reference sets `type` to `"ref/prompt"` and gives the prompt's `name`:

```json
{
  "type": "ref/prompt",
  "name": "code_review"
}
```

With that value in `ref`, the server knows the request concerns the prompt named `code_review`. The argument being completed goes in the separate `argument` parameter, and the params also need `_meta`.